Trimming the `runc` class definition down to a name and a handler would let self-hosted Claude Managed Agents sandboxes run beside the cluster's other workloads. That breaks the rule that sandboxes under `runc`, the standard container runtime, get nodes to themselves. The cause is that one Kubernetes object controls two things for sandbox pods: the runtime they use and the nodes they run on. That object is the RuntimeClass, and its `scheduling` block has to stay.